**Q: Just confirming: the SaaS review in the commercial-legal plugin adds to the ordinary vendor checks and doesn't replace them, right?**

Correct. The saas-msa-review skill in anthropics/claude-for-legal tells Claude to read the team's config file first:

```
~/.claude/plugins/config/claude-for-legal/commercial-legal/CLAUDE.md
```

That file holds the playbook, meaning the team's recorded contract positions. The general playbook for the company's side of the deal, covering liability, indemnity, termination and governing law, applies fully, so Claude is instructed to run all the standard checks from the vendor-agreement-review skill. On top of that standard playbook check, saas-msa-review adds a SaaS-specific overlay on the terms it says bite hardest in subscription deals.